**We change our minds a lot. If I record a decision in KoalaFix and later overwrite it, is the old one lost? And how do I say "yes, I checked, this is still true"?**

The old value survives. KoalaFix, the shared memory connector for software teams, has a `remember` tool that records a team decision, rule or fact under a name, and earlier values stay in that note's history. For confirming something, use the `verify` tool. It marks that a fact's source still holds, or, if the source has changed, records the new value. So a team rule would be written down with `remember`, and a teammate who later rechecks a fact against its source would reach for `verify`.